**Q: Since Zoom account settings are updated with PATCH, I assume changing the account owner is a PATCH too. Also, can I fetch the account's domains?**

The owner update uses `PUT`, not `PATCH`. In the Zoom Accounts API, as inventoried in the Accounts reference of the Zoom plugin for Claude, `PUT /accounts/{accountId}/owner` updates the account owner, under the operation ID `UpdateTheAccountOwner`. Domains are available through two separate `GET` requests:

```
GET /accounts/{accountId}/managed_domains
GET /accounts/{accountId}/trusted_domains
```

The first returns the account's managed domains and has the operation ID `accountManagedDomain`. The second returns the account's trusted domains and has the operation ID `accountTrustedDomain`. All three operations fall under the Accounts tag.